**Failures that surface at run time, not at save time**

An agent on a self-hosted Claude Managed Agents server can be stored without complaint and then hit failing turns. One cause is a gap between two parties: the server agreed to fast mode for the model, while the inference provider answering the calls does not offer that model in fast mode. Passing the save shows only the server's side. Until you have confirmed both sides, drop the field that asks for fast mode, which is `speed` with the value `"fast"`.